**One generic "file error" string for all memory commands, or different ones?**

Use different ones. Claude's memory tool handles errors in patterns similar to the text editor tool's, and each command has its own documented messages. A few examples:

- `create` on an existing file: `"Error: File {path} already exists"` (overwriting instead is also a valid choice).
- `str_replace` on a missing file: `"Error: The path {path} does not exist. Please provide a valid path."`
- `delete` on a missing path: `"Error: The path {path} does not exist"`
- `rename` onto an existing path: `"Error: The destination {new_path} already exists"`

Whichever message applies, your application returns it in the `content` of the tool result with `is_error` set to `true`.